A training manager with no programming background wants to adapt one of Anthropic's role packages for her company. She fears that it will involve servers, compiling and a developer's time.

It involves none of those. Every component of a plugin in the anthropics/knowledge-work-plugins repository is file-based markdown and JSON, with no code, no infrastructure and no build steps. Every plugin follows the same structure:

```
plugin-name/
├── .claude-plugin/plugin.json   # Manifest
├── .mcp.json                    # Tool connections
├── commands/                    # Slash commands you invoke explicitly
└── skills/                      # Domain knowledge Claude draws on automatically
```

The file `.claude-plugin/plugin.json` is the manifest, and `.mcp.json` holds the tool connections. The `commands/` folder contains slash commands that a user invokes explicitly, while `skills/` contains domain knowledge that Claude draws on automatically. To add her company's terminology and processes she edits the skill files.